To answer "is this variety in stock anywhere?", a garden-design agent on the Claude API reads pages of nursery inventories, and that bulk then rides along for the rest of the design session. The stock check is self-contained, which suits a subagent: a nested loop that absorbs its own heavy tool results and hands one line back to the parent, such as the nursery's name and quantity. The subagent can optionally run on a cheaper model. Two limits apply. It starts a fresh prefix and shares no prompt cache with the parent. It is also a poor fit when the deciding model needs the intermediate context to judge well; if the designer must weigh substitute plants from those same listings, the inventories belong in the parent conversation.